**Compatibility sheet: models, platforms and streaming limits for client-side fallback**

Before planning around client-side fallback, confirm that your models, platform and SDK language line up. The feature is in beta, and it consists of SDK middleware that retries a refused request on the models in a developer's list.

**Supported models**

| Family | Model IDs |
|---|---|
| Haiku | claude-haiku-5-5 |
| Sonnet | claude-sonnet-5-5, claude-sonnet-5-6 |
| Opus | claude-opus-5, claude-opus-5-5, claude-opus-5-6 |
| Mythos | claude-mythos-5, claude-mythos-5-1, claude-mythos-5-2 |
| Fable | claude-fable-5, claude-fable-5-1, claude-fable-5-2 |

**Supported platforms, all at beta status**

- Claude API
- Microsoft Foundry
- Claude Platform on AWS
- Amazon Bedrock
- Amazon Bedrock (bedrock-runtime)
- Claude Models on Google Cloud (Google managed)
- Claude Models on Google Cloud (Anthropic managed)

**Limits that depend on streaming and on the SDK**

Support for a model and a platform does not mean that each streamed refusal gets a retry. The middleware continues a stream only if a credit token is available, and some refusals provide none. In that case the stream ends refused even though models remain on the list. Which refusals behave this way depends on the SDK.

The programming language also decides how much of a fallback entry, meaning one item in the list, takes effect. While streaming, the Ruby, Java, C# and TypeScript SDKs use an entry's `model` and `speed` and disregard its other settings. If a setting is being dropped for this reason, move the value onto the request or disable streaming for that request.